**How do I negate a condition in a Claude Approvals policy?**

*I'm new to this. I put NOT in front of a condition in our Claude Approvals policy file, like I would in SQL, and the file got refused with "a condition has no NOT". Is there some other keyword for it?*

Drop the NOT and write the opposite operator instead. Claude Approvals is the check on GitHub pull requests that reports who still has to approve, and the conditions in its policy file have no NOT, which is what the message is telling you. Rewrite the condition so that its operator expresses the negation directly. Make the change before relying on the policy, since this one refusal leaves the whole policy file unusable, not just that condition.